"I ask, you answer" is the drill-me pattern, and under it a student is asked for a case's holding before being given it. The student must also have done the reading, since the questions depend on text already absorbed. These two limits, no substitute for reading the case and no holding supplied unasked-for first, are declared by `cold-call-prep`, a skill in the Law Student plugin of Anthropic's claude-for-legal repository.